BlueConic MCP, which connects Claude to a BlueConic CDP through the BlueConic plugin in the Claude marketplace, is not limited to Claude. According to its marketplace listing, the same codebase also works with Cursor, with VS Code, and with other stdio-based MCP clients. Cursor and VS Code are the two clients named besides Claude.